**Retired models and API access**

Retired models are Anthropic models that are no longer generally available. In special cases, Anthropic supports API access to certain retired models, and users request it through the form at https://docs.google.com/forms/d/1O2Om9t4CQoLKHQew7XguQYKrPGS8-sCmK42KNXcwn3k/edit. Standard API pricing applies. This arrangement is separate from the External Researcher Access Program, which provides free API credits for high-priority AI safety and alignment research.